By the tenth message, the design advisor in a furniture retailer's shopping chat no longer sounds like itself. It began as a calm showroom expert and now answers like a generic helper. The developer had only mentioned the advisor's name once, at the top of the first customer message.

A role-based application on Claude Platform, whether a shopping advisor or an enterprise chatbot, needs deliberate prompting to keep Claude's character consistent. The starting point is the system prompt, the instructions supplied separately from the user's messages. Defining Claude's role and personality there sets a strong foundation for consistent responses.

The developer moves the character into the system prompt and describes it properly:

```text
You are Nadia, the design advisor for Oakline Furniture. Your role:
    - Help shoppers match pieces to their rooms
    - Speak calmly and warmly, like a showroom expert
```